**Distributed meeting creation in the Zoom plugin: principles and topology**

The GitHub repository anthropics/knowledge-work-plugins holds a partner-built Zoom plugin, a Claude plugin for planning, building and debugging Zoom integrations. One of its reference files, `skills/general/references/distributed-meeting-fallback-architecture.md`, is titled "Distributed Meeting Creation and Event Processing with Fallbacks". The file recommends its design for high-volume meeting creation with resilient event processing.

Five core considerations shape the design: separation of planes, idempotency and dedupe, token isolation, backpressure and queueing, and fallback mechanisms. The first of these divides the system in two. The command plane consists of the REST APIs that create and update meetings. The event plane consists of webhook ingestion and asynchronous projection, where projection means turning incoming events into stored meeting state.

The reference topology assigns these duties to three groups of components.

On the command side, an API Gateway passes requests to a Meeting Command Service. That service relies on four things: an idempotency store on Redis or Postgres, a token broker, the Zoom REST API, and an outbox or event bus.

On the event side, Webhook Ingress begins with signature verification and URL validation. A queue built on Kafka, SQS or Rabbit follows, together with projection workers and a meeting state store.

The third group, Recovery Services, has three members: a retry worker, a reconciliation poller that pulls data over REST, and a dead letter reprocessor.